The sales team at a warehouse-training platform wants to put an "apply to stop data retention" link in its newsletter, which goes to every subscriber, including freelancers and people who reach the product through a reseller.

Claude Platform's application for zero data retention (ZDR) is narrower than that. An end customer applying to Anthropic must meet all three conditions:

- It is an established company that Anthropic can verify from public records.
- It has a direct agreement with the vendor.
- It uses the vendor's product for its own internal business use.

Meeting two of the three isn't enough. Vendors are also asked to refer only end customers who need ZDR and are likely to qualify, and to send enrollment links only to those. The platform should drop the newsletter idea and send links to selected companies that fit.